**Q: A `navigate` call timed out, yet a file download kicked off during it. Can the error result carry that event?**

No. In the Claude API's browser use tool (`browser_toolset_20260801`), a result with `is_error: true` carries error text and no `browser_state` block, so it has no `state_changes` (the list of a call's side effects) either.

```json
{
  "type": "tool_result",
  "tool_use_id": "toolu_01LeUTyqkhRxBFq1QTG3pkwN",
  "toolset_name": "browser",
  "is_error": true,
  "content": "Error: Navigation to https://example.com/status timed out after 30 seconds. The page may be unavailable."
}
```

Hold the download event and report it on the next successful result. Tabs work differently. A tab that opened during a failed call never gets a `tab_opened` entry, and it simply shows up in the `tabs` inventory of the next successful result.